A mistake to look for when reviewing search or RAG (retrieval-augmented generation) code that uses Voyage AI embeddings is a call that never says what kind of text it is embedding. Telling the model whether it has a query or a document can give better dense vectors and, in turn, better retrieval. The parameter for this is `input_type`, and for retrieval it should be neither missing nor `None`. This HTTP request marks its texts as searchable content, and a search query would use `"query"` instead:

```bash
curl https://ai.mongodb.com/v1/embeddings \
  -H "Content-Type: application/json" \
  -H "Authorization: Bearer $VOYAGE_API_KEY" \
  -d '{
    "input": ["Sample text 1", "Sample text 2"],
    "model": "voyage-4",
    "input_type": "document"
  }'
```